Tabulation of Individual Participant Data, section 9.4.8 of the clinical-trial-protocol skill in Anthropic's life-sciences repository, puts all individual participant data into appendix listings. These cover demographics, adverse events (AEs), concomitant medications, laboratory data, efficacy endpoints and protocol deviations. Serious AEs, AEs leading to discontinuation, and deaths with narratives each get a separate listing. The sort order is treatment group, then subject ID, then visit or date. The listings support summary tables, are available for regulatory inspection and help identify individual participant patterns.